**`At least one tool must have defer_loading=false`: cause and repair**

`At least one tool must have defer_loading=false` is a request-time error from the Claude API. It appears when every tool in the request has `defer_loading: true`, the flag that leaves a tool for tool search to load. Removing `defer_loading` from one or more tools clears it. While editing, confirm that the tool search tool is not among the deferred ones, because it must never be deferred.